**Do search results have their own citation granularity rules?**

*Experienced with Claude's Citations feature, and now adding `search_result` blocks to a RAG service. I assumed I'd have to learn a new way of chunking. True?*

Not if you have worked with custom content documents. Search result blocks in the Claude API follow the same model that custom content documents use in the Citations feature: you supply the content as text blocks, and a citation points to a range of those blocks by index.

For a `search_result` block, the range is given by `start_block_index` (0-based) and `end_block_index` (exclusive) over the `content` array, and `cited_text` is the full text of that slice. Your block sizes set the granularity. Smaller blocks give finer citation boundaries, while a single block means each citation returns everything. These citations have the type `search_result_location` and carry the `source` and `title` you provided.